**Q: Our threat intel team organizes its work around MITRE ATT&CK. Has Anthropic published anything that puts real AI-assisted attacks into those terms?**

Look at Anthropic's LLM ATT&CK Navigator analysis, where LLM stands for large language model. It appeared in an article dated June 3, 2026, titled "Mapping AI-enabled cyber threats: Insights from the LLM ATT&CK Navigator." The analysis took a year of real-world AI-enabled cyberattacks and mapped them onto the MITRE ATT&CK framework. Anthropic's stated aim was to show how threat actors are weaponizing AI.